The team behind a video-rendering service already has plenty of its own machines and wants its agent's sandbox to live there. A developer copies an existing environment definition, leaving in the block of network rules and the list of packages to install, and wonders which parts still count.

Claude Managed Agents (beta) covers this with a self-hosted environment, meaning one whose `type` is `"self_hosted"`. Its `config` is bare, holding only the type:

```json
{"type": "self_hosted"}
```

The copied `networking` and `packages` settings should be dropped, because neither applies to self-hosted environments. The environment is created with `POST /v1/environments`, which needs the header `anthropic-beta: managed-agents-2026-04-01`. In the Python and TypeScript SDKs the method is `client.beta.environments.create`, and it adds that header automatically.